**I'm new to task budgets on the Claude API. Is there a standard number everyone uses?**

Don't use a fixed default or a guess; measure your own workload. A task budget (beta) is an advisory token allowance for a full agentic loop, so the right size depends on how much work your loop does.

Run a representative sample of tasks with no `task_budget` set and record the total tokens for each. Add up `usage.output_tokens`, which covers text, thinking and tool calls, over every request in the loop. Then add the tokens of the tool results you append between requests. In Python:

```python
client = anthropic.Anthropic()

response = client.messages.create(
    model="claude-opus-5-6",
    max_tokens=4096,
    messages=[
        {"role": "user", "content": "Review the codebase and propose a refactor plan."}
    ],
)

print(response.usage.output_tokens)
```